**`default_headers`, `extra_headers` and header casing**

`default_headers`, `extra_headers`, `with_options(default_headers=...)` and the `ANTHROPIC_CUSTOM_HEADERS` environment variable are ways to add headers to requests in the Anthropic Python SDK. Version 1 matches header names case-insensitively everywhere it merges them. An entry from any of these replaces a same-named header in any casing, even one the SDK sets itself, and is no longer sent next to it.

```python
client = Anthropic(default_headers={"USER-AGENT": "my-app/1.0"})
# 0.x: sent `User-Agent: Anthropic/Python ...` and `USER-AGENT: my-app/1.0`
# v1:  sends only `USER-AGENT: my-app/1.0`
```